The head of procurement has asked for contract notes that cover only whether she can sign and what she must do. The counsel writing to her has two approvers still unrouted and wants to keep that list out of the main text.

The stakeholder-summary skill in the commercial-legal plugin of Anthropic's claude-for-legal repository allows the list to move but not to vanish. The list is the escalation reconciliation, a tally of the approvers a review named against the escalations routed. It normally sits between the "catch" paragraph and the action checklist. If the stakeholder-facing summary needs to stay narrow, it can live in a "routing status" footer or an attached note instead.

It still has to exist. The skill gives its reason this way: "A summary that implies routing is complete when it is not is worse than no summary."